An autocomplete menu needs options to show, a file list needs the names of available documents, and a message may need extra context attached before it goes to Claude. All three needs come down to bringing data into the application. On a Model Context Protocol (MCP) server, the primitive suited to that job is the resource, which the app's own code fetches when it decides to.